canva-creator, the campaign skill in Anthropic's small-business plugin, has Claude confirm the owner's Canva tier during pre-flight, before the first stage begins. According to the skill, Canva Pro and Teams have no autofill API, so on those tiers a template has to be selected manually from the user's library. Canva Enterprise differs: the skill states that it can autofill from brand templates.